A car-sharing operator runs Claude Managed Agents in a cloud environment and has moved most keys into vault `environment_variable` credentials, where the shell sees an opaque placeholder and the real secret is substituted at egress. Three integrations are left over. The mapping client checks its key's format on startup and refuses the placeholder. The fleet-control token is one the team keeps strictly on its own servers. The diagnostics job depends on a binary installed on the operator's host.

Each matches a case where the vault credential doesn't fit: local format validation, a secret that must never leave your infrastructure, and a call needing host-side binaries. Self-hosted sandboxes, which don't yet support these credentials, are a fourth.

All three become custom tools. The operator's process reads the event stream, executes each allowed `agent.custom_tool_use` with its own credentials or binaries, and returns `user.custom_tool_result`.